**Q: We already restrict built-in tools for tasks in Claude Desktop on third-party (3P). Do I need separate rules so Chat respects them?**

A: No. The `disabledBuiltinTools` and `builtinToolPolicy` settings apply in Chat the same way they do in tasks and Code sessions. Adding `"WebFetch"`, for example, removes web fetch from Chat conversations too. That example has an exception: if you route Web Fetch through your own MCP server, the entry doesn't remove web fetch from Chat.

Web tools have one extra scoping option. An entry for a web tool can leave Code out, or it can cover Code alone, so Code sessions can be treated differently from Chat and tasks for those tools.